**Design note: missing and partial answers in Claude project compliance activities**

A system that ingests `GET /v1/compliance/activities` from the Compliance API needs a state for "not known", because several fields on Claude project document activities can be empty without implying a result.

The first case is `inference_hooks_not_checked_reason`, found on `claude_project_document_uploaded` and `claude_project_document_updated`. When set to `"circuit_breaker_tripped"`, `"failed_open"` or `"unspecified"`, it explains why content was stored although the Inference hooks endpoint gave no verdict, and it can also be null. Checked content omits the field. So do records made in shadow mode, content left out by the Inference hooks rollout percentage, uploads to which no check applies, and records older than the field itself. For that reason the data model must never derive "a check ran" from absence.

The second case is `purview_sensitivity_labels` on `claude_project_document_uploaded`, which holds the Microsoft Purview sensitivity labels of the file behind the document's text. A null or missing value means that no answer was recorded. One possible cause is that Anthropic had not enabled the field for the organization, and another is that the document was saved as text without its file. The system can't conclude from absence that the field was off.

A present value needs equal care. "No label found in the file" is stored only when `type` is `found` and `labels` is empty. "Labeled" requires entries in `labels`, since `found` by itself doesn't establish that a label existed. Any unfamiliar `type` maps to the unknown state.